**How is the specification in SEP-2149 organized? I want to know which bit my group has to fill in.**

There are two parts, and your group fills in the second. SEP-2149, a Model Context Protocol Specification Enhancement Proposal created on 2025-01-15 and now Final, starts with Group Governance. Those are the rules for all MCP Working Groups and Interest Groups, with lighter expectations for Interest Groups where appropriate. The second part is the Charter Template, a structure that each group completes to document its own mission, scope, leadership and operations. So the first part is common to every group, while the charter is specific to yours. Bear in mind that the SEP is a historical record of the accepted design, without later changes.